**Do researchers see my email next to my interview answers?**

*If somebody at Anthropic sits down and reads my December 2025 Anthropic Interviewer transcript, is my email address attached to it?*

Not during review by the product and research teams. Anthropic Interviewer is the research survey tool that runs on Claude Free, Pro and Max. For sessions completed in December 2025, if Anthropic's product and research teams review your responses directly, those responses are de-identified from your user ID while they are being reviewed. Your email address is an example of such a user ID, so a reviewer on those teams reads the answers separated from it.